`BetaRunnableTool` is a class name that the Claude API's Java and PHP SDKs share, though each builds it its own way. It represents a tool that the beta tool runner executes when Claude calls it. Java imports it from `com.anthropic.helpers` and uses the `of` factory with an input class (here `CalculateSum`, holding fields `a` and `b`) and a lambda. PHP imports it from `Anthropic\Lib\Tools` and calls the constructor. Ruby subclasses `Anthropic::BaseTool` instead.

```java
BetaRunnableTool calculateSum = BetaRunnableTool.of(
    CalculateSum.class,
    input -> BetaToolResultBlockParam.Content.ofString(
        String.valueOf(input.a + input.b)));
```

```php
$calculateSum = new BetaRunnableTool(
    definition: [
        'name' => 'calculate_sum',
        'description' => 'Add two numbers together.',
        'input_schema' => [
            'type' => 'object',
            'properties' => ['a' => ['type' => 'number'], 'b' => ['type' => 'number']],
            'required' => ['a', 'b'],
        ],
    ],
    run: fn (array $input): string => (string) ($input['a'] + $input['b']),
);
```